**How to save Zoom raw video to a YUV file and play it back**

These steps come from the Windows raw video capture guide in the Zoom plugin for Claude. They assume that your application already receives frames from the Zoom Windows Meeting SDK as `YUVRawDataI420*` objects, which hold video in YUV420 (I420) format: a brightness plane Y and two color planes, U and V.

1. Open `output.yuv` with the flags `std::ios::binary | std::ios::app`. Append mode places each new frame after the ones already in the file.
2. Work out the plane sizes. Y is `width * height` bytes, and U and V are each a quarter of that, `ySize / 4`.
3. Write the planes in I420 order: the Y buffer, then the U buffer, then the V buffer.
4. Close the file.

```cpp
void SaveToRawYUVFile(YUVRawDataI420* data) {
    std::ofstream file("output.yuv", std::ios::binary | std::ios::app);
    
    size_t ySize = data->GetStreamWidth() * data->GetStreamHeight();
    size_t uvSize = ySize / 4;
    
    file.write(data->GetYBuffer(), ySize);
    file.write(data->GetUBuffer(), uvSize);
    file.write(data->GetVBuffer(), uvSize);
    
    file.close();
}
```

Every call adds `width * height * 1.5` bytes. At 1920x1080 that comes to 3,110,400 bytes per frame, made up of 2,073,600 bytes of Y and 518,400 bytes each of U and V (960 * 540).

To watch a file of 1920x1080 frames, run `ffplay` and tell it the format, pixel format, frame size and frame rate:

```bash
ffplay -f rawvideo -pixel_format yuv420p -video_size 1920x1080 -framerate 30 output.yuv
```